One reporting job that must run on both Claude Platform on AWS and Claude Models on Google Cloud (Anthropic managed) can't rely on `/v1/organizations/usage_report/messages`. That path belongs to the legacy Usage and Cost API and is available on Google Cloud but not on AWS. The endpoints callable on both clouds are `/v1/organizations/analytics/usage` and `/v1/organizations/analytics/cost`, which are in beta and belong to the Usage and Cost Analytics API.